# Message Batches API rate limits

Message Batches API rate limits on Claude Platform cover two things: the HTTP requests made to the Batches API, and the number of requests within a batch that are waiting to be processed. Separately, processing might be slowed down based on current demand and the developer's request volume. When that happens, more requests might expire after 24 hours, which is the time limit for completing a batch.